**Which call starts a message batch? (Anthropic SDK, C#)**

*Method name and argument type, please. C#, Message Batches API.*

The method is `client.Messages.Batches.Create`, and its argument is a `BatchCreateParams`. The `Requests` property of that object holds the individual batch requests, one entry for each message that you want Claude to produce. Await the call to get the batch object back:

```csharp
AnthropicClient client = new();

var batch = await client.Messages.Batches.Create(new BatchCreateParams
{
    Requests =
    [
        new()
        {
            CustomID = "review-42",
            Params = new()
            {
                Model = "claude-opus-5-6",
                MaxTokens = 1024,
                Messages = [new UserMessageParam { Content = "Summarize: great battery, dim screen." }],
            },
        },
    ],
});
```

To batch more work, add more entries to `Requests`. The returned `batch` has an `ID`, which you pass to `Retrieve` to check progress and to `ResultsStreaming` to read the output.